**We updated everyone to Claude Code 2.1.345, but it still isn't signing developers in to our cloud provider. Our sign-in flow in the admin console says `broker`. Is that related?**

It is. When **Workforce Identity sign-in flow** or **Entra ID sign-in flow** in the Enterprise Admin Console is `broker`, Claude Code 2.1.345 and later signs developers in only after an admin allows browser sign-in in place of the broker. Allowing it is optional, and it requires a redirect URI that ends in `/gateway-sign-in/callback`. Until you allow it, things work as on earlier versions: each developer needs their own Google Cloud credentials (for Workforce Identity) or Azure credentials (for Entra ID).